**Q: Eligibility list downloaded, matching script in hand. Anything else before my first EFS onboarding call?**

Two more items. Your organization has to be set up to offer Enterprise Frontier Safeguards (EFS), and you need a credential for onboarding calls.

The credential has two conditions. It must carry the Developer role or higher, and it must come from the organization that carries your customers' traffic. If you also keep an internal organization for your own use of Claude, a credential from there isn't the one to use. Marking user profiles in the Claude Console has a separate role requirement: that route is for an Organization Admin.